**Q: I put a user name and password in front of the host in `ANTHROPIC_BASE_URL`. Do those show up in cma-dispatcher's error messages, and do the sandboxes see them?**

The dispatcher and the sandboxes are treated differently. `cma-dispatcher`, which hands Claude Managed Agents work to Kubernetes sandbox pods, leaves a user name and password written ahead of the host out of its own requests. An error that quotes one of those request URLs therefore does not contain them. Sandboxes, however, are handed the URL whole, so the user name and password do reach them. Inside the user name or password, write `/` as `%2F`, `?` as `%3F` and `#` as `%23`, because a raw one ends the host.